A theater company's treasurer has issued virtual cards to the costume, lighting and set crews. The season is ending: some cards need a lower ceiling, some should stop working until autumn, and some are finished for good. Editing them one at a time would take her an evening.

She reads the Privacy.com listing in the Claude marketplace. It describes the plugin as "an AI-powered virtual card agent that helps you make changes programmatically and at scale." According to the listing, the plugin gives deeper control over payments with features such as spend limits, card pausing and card closing. Those three features correspond to her three piles of cards, and the plugin's tools include update_card_spend_limit, pause_card and close_card. To begin, she follows "Add to Claude" at claude.com/marketplace/plugins/privacy.